**Q: The sandbox container disappears about a minute after the agent replies. Is something killing it?**

That's the default behavior in a Docker Compose deployment of self-hosted Claude Managed Agents. The `.env` variable `CMA_SANDBOX_MAX_IDLE` sets how long a sandbox keeps running after a turn, and its default is 1 minute. Change that variable if you want sandboxes to stay up for a different length of time between turns.

Stopping an idle sandbox doesn't remove the session's files. They sit on the session's `/workspace` volume, and the next sandbox finds them there. `CMA_SANDBOX_MAX_IDLE` also has no effect on the separate limit that stops any sandbox after about 1 hour, which no setting changes.